Typing three export commands before each work session has worn on Noor, a student using a Claude Code plugin that reaches her course database. She would like to keep the values in a file.

Her plugin uses a stdio MCP (Model Context Protocol) server, the kind that receives credentials through environment variables. The documentation template in the authentication reference of the plugin-dev toolkit's mcp-integration skill offers a `.env` file as an alternative to exporting each variable:

```
DATABASE_URL=postgresql://localhost:5432/mydb
DB_USER=myuser
DB_PASSWORD=mypassword
```

The template says to add the file to `.gitignore`, which keeps the password out of git. It gives two ways to load the file:

```bash
source .env
```

or

```bash
export $(cat .env | xargs)
```

Noor replaces the sample values with her own, adds `.env` to `.gitignore`, and runs one of the two commands.